**My MCP client never got a reply to `tools/call`. No response means it didn't run, so I can resend, right?**

That assumption is unsafe. Model Context Protocol (MCP) version 2026-07-28 warns that when the response to a `tools/call` request is lost, the tool may already have executed on the server. Calling it a second time can repeat whatever effects the first call had. Before resending, check the tool's annotations: `readOnlyHint` and `idempotentHint` can help a client decide whether a retry is safe. That guidance comes with a condition, though. It applies to tools from trusted servers, so the two hints are offered as a basis for the retry decision only in that case.